**Which connector versions can freeze a server's tool list?**

Freezing the tools that a remote Model Context Protocol (MCP) server offers Claude, so that server-side edits don't alter a running Messages API conversation, is called pinning, and it is a beta capability of the MCP connector. Two headers support it: `mcp-client-2026-11-21` and `mcp-client-2026-09-15`. Send whichever one your platform accepts, and only one. An integration still on `mcp-client-2025-11-20` has to change headers first, as that version offers no pinning and no images from MCP tools.